**Signing in with Claude: generally available yet?**

*A teammate told me Claude sign-in is finished and stable, so we could make it the login for our paid product at launch. True?*

Your teammate is mistaken about its status. Signing in with Claude is a Beta Service, which means prerelease software. Anthropic provides it under your agreement with Anthropic, such as the Commercial Terms of Service, together with the Service Specific Terms.

Two consequences matter for your launch. The endpoints, parameters, and behavior can change while the beta lasts, so code that works today could need updates. The service also might not be suitable for production use. Read both sets of terms and weigh those caveats before your paid product depends on it.